**Q: Oracle's Databricks migrator plugin for Claude only moves notebooks, right?**

No, its stated scope is wider than notebooks. According to Oracle's listing in the Claude plugin marketplace, the Oracle AI Data Platform Workbench Databricks Migrator covers four kinds of things: notebooks, jobs, schedules and catalog DDL (the data definition statements for the catalog). The direction of travel is from Databricks to Oracle AI Data Platform, abbreviated AIDP. Oracle also describes the plugin as handling both stages of the work, saying that it plans the automated migration and then executes it.